Fewer approval prompts for shell commands that already run inside a sandbox, under network or filesystem limits, come from a single Claude Code setting that also affects Code sessions in Claude Desktop. With it enabled, the majority of sandboxed commands execute without waiting for the user, though some can still ask. The setting is `sandbox.autoAllowBashIfSandboxed`, the value is `true`, and the default is off. Administrators who deliver it through Claude Code managed settings should know that such settings can replace Claude Desktop's own sandbox.